Sorting candidate setups by price, a developer at a climbing-gym membership service assumes that the most expensive row will find the most bugs in a sprawling codebase. Anthropic's defect-search benchmark on Claude Managed Agents, with ten runs per configuration, complicates that assumption.

Take the configurations that did not use Claude Fable 5.2 and scored above mean F1 0.80. In every pair, the ranges from lowest to highest run overlapped. Their prices were far apart: Claude Opus 5.5 directing Claude Sonnet 5.5 subagents (helper agents) averaged $139 USD per run and ranged from 0.814 to 0.850, while Claude Fable 5.1 alone at `high` effort averaged $716 USD and ranged from 0.829 to 0.861.

Overlap does not mean equal averages: Claude Opus 5.5 alone scored 2.3 points higher at `high` than at `medium` (95% interval 0.7 to 3.9). The developer can start from the $139 USD layout and repeat runs before paying more.